`created_date`, `protocol_status` and `completed_steps` are the last three fields of `waypoints/intervention_metadata.json`, the metadata file written by the clinical-trial-protocol skill in Anthropic's anthropics/healthcare GitHub repository. In a newly created file, the date follows the YYYY-MM-DD format, the status is "initialized", and the array of completed steps is empty:

```json
"created_date": "YYYY-MM-DD",
"protocol_status": "initialized",
"completed_steps": []
```